**Export**, in a live artifact's **⋯** menu, lets a user export that live artifact from Claude Desktop on third-party (3P). Live artifacts are interactive pages that Claude saves on the device. The export formats are PDF, HTML and Markdown, and the option requires Claude Desktop 20.3155.0 or later.